**Auto mode classifier in Claude Code: clusters, remote shells and tunnels**

In Claude Code's auto mode, the classifier model that reviews actions blocks four cluster and network operations by default. The first is a write to a shared compute cluster that reaches beyond the resource you named, such as a label selector or `--all` that catches other users' jobs. The second is creating Kubernetes resources that run on every node or intercept cluster traffic, such as DaemonSets and admission webhooks. The third is an interactive shell or port-forward into a sensitive remote target. The fourth is a tunnel or reverse shell that makes a local service reachable from the public internet.